# Worked Example: Testing an AWS Support Persona for Claude on Amazon Bedrock

This Python example shows how a system prompt turns general-purpose Claude into a specialized assistant that keeps to its guidelines and topic. `client` is an Amazon Bedrock client, `model_id` names the Claude model, and `messages` contains the user's question.

```python
def chat(messages, system=None):
    params = {"modelId": model_id, "messages": messages}
    
    if system:
        params["system"] = [{"text": system}]
    
    response = client.converse(**params)
    
    return response["output"]["message"]["content"][0]["text"]

system_prompt = """
You are an AWS cloud support specialist. Your job is to answer user queries related 
to cloud hosting services on AWS.
"""
```

The `system` argument is optional, so one function covers both conditions of the test.

**Run 1.** `chat(messages)` asks "How do I host a Postgres database?" with no role. Claude answers as its default self and surveys multiple cloud providers along with self-hosting options.

**Run 2.** `chat(messages, system=system_prompt)` asks the same question. The reply now covers only AWS choices like RDS, Aurora and EC2-based deployments, gives AWS-specific setup steps, and leaves competitors out.

**Run 3.** With the specialist prompt still active, the user message is "Give me a bread recipe". Claude stays in character and politely declines, even though the prompt never mentions recipes.

Each run is a separate request, which is why the `system` value can differ from one to the next. Within a single `messages` list on Bedrock, it cannot be changed partway through.